**Does Anthropic's SDK pick the exception class from the `type` string in the error JSON? I'm designing overload handling in PHP and assumed so.**

No. The Claude API SDKs choose the error class from the HTTP status and, when there is one, the error code. The `error.type` field in the body plays no part in that choice.

Overloads are where this shows. A 503 response whose type is `overloaded_error` counts as a general 5xx. It doesn't match the 529 class, which is `OverloadedException` in PHP and Java and `OverloadedError` in Ruby. In PHP that 503 reaches your `InternalServerException` handler. If both cases should share one code path, catch the 5xx class and read the type yourself, with `getType()` in PHP.